The Pipe17 connector for Claude is used by signing in with a Pipe17 account. That account reaches every organization the user belongs to in Pipe17, an order management system for brands and third-party logistics providers. Once signed in, Claude acts as the person's Pipe17 user, and it sees only what that user can see.